Bad context produces bad answers even from a perfectly written prompt, while the right context lets a straightforward prompt deliver the needed results. This view comes from a team at Carta Healthcare whose hard work went into a pipeline that, at runtime, gathers the correct documentation, timeframe and priority order for the model. That work, called context construction, posed the team's hardest problems, more so than perfecting a prompt. The claim is Matthew Mazzanti's, the company's Software Engineering Manager, as quoted by Anthropic in April 2026.